**How to handle refusals in a streaming chat feature with the Anthropic SDK**

A chat screen that streams Claude's reply needs a plan for declined requests, which are marked `stop_reason: "refusal"`. The Anthropic SDK can automate part of that plan through middleware, the hook that runs code before a request goes out and after the response comes in.

1. **Register the built-in refusal-fallback middleware.** The SDK includes it but leaves it off. A client that has not registered it never tries another model through it.
2. **Send requests through the beta Messages client.** In Python that is `client.beta.messages`. When a request sent this way is declined, the middleware automatically submits it again to a fallback model, and you write no resend logic.
3. **Keep a refusal branch in the streaming code.** On a streaming request the middleware may deliver the refusal straight to your code and skip the resend. That can happen even though a fallback model has not been tried yet. Check for `stop_reason: "refusal"` and decide what the screen shows in that case.
4. **Pick its place among your other middleware.** The order of registration sets the layers. Each middleware surrounds the next one, so with Python's `middleware=[first, second]`, `first` starts its outbound code ahead of `second` and runs its return code once `second` is done. A middleware registered first is therefore the last one to handle the response before the SDK does.

Step 3 matters even when the other steps are correct, since registration alone does not guarantee that a streamed refusal gets a second attempt.